# Troubleshooting: a service rejects Claude Code self-hosted session tokens

These entries cover services that verify `CLAUDE_CODE_SESSION_ACCESS_TOKEN`, the Anthropic-signed JWT given to every session in a Claude Code self-hosted environment (public beta on Team and Enterprise plans) so that services can confirm a request's origin and identify the session's creator.

**No token verifies, and sessions run behind a self-hosted Agent Proxy.** By default such sessions hold a token that is usable only through the proxy, which your services have no way to verify. Register the runner directly.

**The JWT library cannot parse the value.** The header, payload, and signature are preceded by `sk-ant-cc-`. Remove that prefix first.

**The value begins with `sk-ant-si-`.** It belongs to an Anthropic-hosted cloud session and was signed with another key set. Rejecting it is correct, as is rejecting any value that lacks `sk-ant-cc-`.

**New tokens suddenly fail with an unknown `kid`.** The `kid` header names the signing key, and Anthropic rotates keys periodically. Tokens issued after a rotation use a key that your cache lacks, so fetch the JSON Web Key Set again, once, before refusing the token. Never pin one key. Older keys stay in the set long enough for their tokens to keep verifying.

**The cached keys may be stale.** The set is served without authentication at `https://api.anthropic.com/v1/code/.well-known/jwks.json` with `Cache-Control: public, max-age=300`. A five-minute refetch interval is safe.

**One session shows up with different tokens.** This is expected. Tokens last four hours by default and eight at most. The runner renews the token ahead of expiry and pushes it into the session, and subprocesses that Claude starts afterward inherit the new value. A token whose `exp` has passed must still be rejected.